A reader who lines up a chart-reading score from the Claude Opus 5.5 system card beside one from Anthropic's Claude Managed Agents cost runs is comparing unlike things, because the system card used another grader and `max` effort. The published leaderboard is also off limits for comparison: the Managed Agents runs had tools, and Claude Sonnet 4.6 replaced the reference judge. Even within those runs, spreads between repeats reached 10 points, with two runs pooled per configuration and three for Claude Opus 5.5. The benchmark is Surge AI's Chartography.